Fatima is tidying a charity's backlog. Some tickets need one tag swapped for another, a duplicate with child tasks must go, and finished work should be shelved.

The `jira-api` skill in Anthropic's anthropics/claude-tag-plugins repository lists the Jira Cloud REST API calls. `PUT /rest/api/3/issue/{keyOrId}` updates an issue with `{"fields":{...}}` to set values, `{"update":{...}}` for operations, or both, and returns `204` on success. The tag swap is an operation on labels:

```json
{"update":{"labels":[{"add":"x"},{"remove":"y"}]}}
```

`DELETE /rest/api/3/issue/{keyOrId}` deletes an issue. Because the duplicate has subtasks, she passes `deleteSubtasks=true`. Shelving uses `PUT /rest/api/3/issue/archive`:

```json
{"issueIdsOrKeys":["PROJ-1"]}
```

Archiving is a Premium feature, so Fatima needs to check that the charity has Premium first.